A finance dashboard built as a Claude artifact has stopped pulling fresh numbers through a colleague's tool connection. The administrator searches the Compliance API feed (`GET /v1/compliance/activities`) for a culprit and finds nothing.

The type he filtered on, `claude_artifact_connector_share_revoked`, records the revocation of a member's connector (MCP server) share on an artifact. Its actor is whoever revoked the share, or the system when the sharing member was found to have only view access.

A share can also stop working, for a time or for good, without this record. Examples he should check:

- the artifact was deleted (`claude_published_artifact_deleted`)
- the member removed the connector, or their account was removed
- the member has not opened the artifact for a long time
- the member no longer has direct access to the artifact
- an administrator turned Live sharing off